Before sending a Bundle's repository list to the Claude Tag API, a Claude Enterprise-only beta, a developer can read the Bundle's current list and note which outgoing entries are missing from it. The comparison is per list, so an entry counts as new unless that same list already holds it. Those entries are the added ones, and a request that includes one can draw a repository error such as `repository_not_available`. Every repository error has status `400`.